**We'd be adapting the On-Call Kit for payments. I get that we rename the failure categories, but does any of the "how to resolve it" material carry over?**

According to the README of Anthropic's On-Call Kit (anthropics/oncall-kit), the resolution patterns transfer beyond CI along with the structure. Its example fits your case: a payments team's card-declines reference, the triage file for that class of failure, would carry a "proposing a ramp-down" block. The pattern is worked out in `skills/triage/references/deploy-rollout.md`, so that file is the model to follow. The word "proposing" matters, because the kit does no auto-mitigation. Claude may end a diagnosis with a paste-ready flag-ramp plan, executing it is a human act, and Claude verifies the result once the human has acted.